**My hookify rule exists, I can see the file, but nothing happens when it ought to fire. Where do I start?**

For a rule that doesn't trigger after creation, the hookify plugin's `/hookify` command file gives a checklist. Verify that the file is in the project's `.claude/` directory rather than the plugin's `.claude/`. Open the file with the Read tool and confirm that the pattern is correct. Test the pattern against sample text:

```bash
python3 -c "import re; print(re.search(r'pattern', 'test text'))"
```

Then verify that the frontmatter, the YAML block at the top of the rule file, contains `enabled: true`. A restart is not part of the fix, since hookify rules work immediately without one.